**`"source": "./"` with no submodule references**

An entry with `"source": "./"` places a Claude Code plugin at the root of its marketplace repository. In v2.1.295 or later, if no component directory, configured path, committed symbolic link, or text in the plugin's files points into a git submodule, Claude Code fetches no submodule for that plugin. Submodules used only by the project's build are therefore left out. The exception is a repository where Claude Code can't tell which submodules hold plugin files; there it fetches all of them.